**I maintain an allowlist of model strings for our gateway. Opus goes 4.6, 4.7, 4.8, so I added `claude-sonnet-4-7` and `claude-sonnet-4-8` as well. Good?**

Remove those two. Neither is among the current Claude models, and constructing IDs by analogy leads to API errors. The Sonnet version numbers don't mirror the Opus ones. Four current Claude Sonnet models are Active, and these are the aliases for your allowlist:

- `claude-sonnet-5-6` for Claude Sonnet 5.6
- `claude-sonnet-5-5` for Claude Sonnet 5.5
- `claude-sonnet-5` for Claude Sonnet 5
- `claude-sonnet-4-6` for Claude Sonnet 4.6

All four have a 1M context window and a 128K maximum output, so one set of token limits serves the whole group.